**The skill from my Claude plugin clearly loads, so the plugin must be fully set up, right? But it can't pull any data from the service.**

A loaded skill doesn't tell you the connector is ready. A Claude plugin's skills, the instructions Claude follows when a task matches, load whether or not you've connected anything. A skill that relies on a connector's service still can't reach that service until the connector shows **Connected**.

Open the plugin from claude.ai/customize/plugins/yours, look under **Connectors**, and add or connect the one marked **Not connected** or **Not added**. On Team and Enterprise plans, an Owner may need to add it first. Do this before running any skill or command that uses that connector.